The specification success criterion of the Skills Over MCP Working Group is a published Resources-based Skills extension for the Model Context Protocol (MCP). The group has met it: the criterion was achieved with SEP-2640, the Skills Extension proposal, which is Final. It is one of the group's three success criteria, alongside implementation and interoperability.